Priya, a contractor, has taken over an iPhone app that embeds Zoom meetings. Before she follows advice from a set of integration notes, she wants to know which release of Zoom's library those notes describe.

The notes are the iOS versioning and compatibility reference in the Meeting SDK skill of the Zoom plugin, a partner-built Claude plugin in Anthropic's knowledge-work-plugins repository. It records the observed local iOS Meeting SDK package version as `v6.7.5.33005`. Its documentation baseline is the iOS Meeting SDK docs tree that was current when it was captured in a crawl.

Priya can compare the SDK version in her project with `v6.7.5.33005`. If her version differs, the same reference's upgrade advice is relevant: re-verify that the category and protocol methods her app calls are available in her release.